A SaaS billing team posts a notice whenever someone edits the logins that Claude uses from Slack. A colleague narrowed the URL paths on one login and no notice appeared.

The notifier listens only for `ccr_agent_proxy_credential_updated`, the Claude Tag Activity Feed event for edits to a Bundle credential. Its `updated_fields` covers three credential fields:

| Name in the feed | Credential field |
| --- | --- |
| `host_constraint` | `allowed_hosts` |
| `auth` | `auth` |
| `display_name` | `display_name` |

Paths are absent from that list. When `path_prefixes` is the only thing changed, the feed records `ccr_agent_proxy_rule_updated` and nothing else. The notifier should subscribe to that event too and read `injected_credential_id` to identify the credential. A host change records both events, so it may need de-duplicating.

The Claude Tag API is in beta and available to Claude Enterprise organizations only.